**Cutting a group off from shared projects completely**

Stopping both current and future project sharing with a Claude Enterprise group takes two changes under Visibility settings in the group's edit form. New shares stop when "Share resources with this group" is switched off, but projects shared earlier stay accessible. Those earlier shares go away when the admin selects "Remove this group's access to all [number] projects" and saves, a step that alone doesn't prevent new sharing. Revocation is a background job, so a group with more than 1000 shared projects may need several minutes or longer.